**Where's the share button for a Claude chat? Can't find it.**

Look in the upper right corner of the chat for a button labeled "Share." Clicking it opens a pop out, and the "Copy link" button in that pop out puts a shareable link on your clipboard.

Sometimes "Share" doesn't appear in that corner. In that case, go to the chat's title and click the three-dot menu "···" beside it. Choose "Share session" or "Share chat," whichever you see, and then use "Copy link" in the pop out to get the link.